# Comparison: Campaign SDK Methods, Campaign SDK Events and Video Client Events in Zoom Contact Center

The Web Reference Map in the contact-center skill of the Zoom plugin (a Claude plugin in Anthropic's knowledge-work-plugins repository) gives three lists for Zoom Contact Center on the web that are easy to confuse. The map writes methods with parentheses and events without them.

| List in the map | Count | Entries |
|---|---|---|
| Campaign SDK methods | 8 | `open()`, `close()`, `show()`, `hide()`, `endChat()`, `waitForInit()`, `waitForReady()`, `updateUserContext()` |
| Campaign SDK events | 6 | `open`, `close`, `show`, `hide`, `engagement_started`, `engagement_ended` |
| Video client events | 6 | `video-start`, `video-end`, `notification-join-call`, `video-click-end`, `video-force-end`, `task-created` |

**Overlap inside the Campaign SDK.** Four words appear in both Campaign SDK lists: open, close, show and hide. The other four methods, `endChat()`, `waitForInit()`, `waitForReady()` and `updateUserContext()`, have no event of the same name. Likewise, the events `engagement_started` and `engagement_ended` have no method of the same name.

**Spelling.** Each list joins words in its own way. Multi-word Campaign SDK methods use camel case, as in `waitForReady()`. The two multi-word Campaign SDK events use an underscore. All six video client events use hyphens.

**Prefixes among the video events.** Four of the video client events begin with `video-`, and three of those four finish with `end`: `video-end`, `video-click-end` and `video-force-end`. Two events in the list lack the prefix, namely `notification-join-call` and `task-created`.

**What each surface has.** The map lists both methods and events for the Campaign SDK, and it lists only events for the video client. No event name is shared between the two surfaces.